Kenji writes long, careful instructions when his retail app asks Claude to summarize text, yet for shelf photos he sends one line: "Check this shelf." The answers are uneven, and he assumes pictures can't be steered the way text can.

They can. The Claude Academy course "Claude with Amazon Bedrock" teaches that the same prompt engineering techniques used for text apply to Claude's vision capabilities and can dramatically increase accuracy. Three are open to him:

- **Guidelines:** state what matters in the photo, such as empty spots and missing price tags.
- **Analysis steps:** list an order of work, for example shelf by shelf.
- **One-shot or multi-shot examples:** show one or several example images with the correct analysis before the target image.

His instructions go in the text part of the user message, next to the image part.